**Q: I run on-call for a platform team and suspect that half our runbooks are out of date. Is there a pattern in the Agent SDK workshop for finding the bad ones?**

Yes, the Runbook auditor. In Anthropic's Agent SDK workshop (anthropics/agent-sdk-workshop), this agent idea checks runbooks against recent incidents and answers one question: which ones are stale?

It uses two tool categories from the workshop's existing library, `ops` and `knowledge`, so it needs no new tool. Its one sub-agent is `verifier`. The other idea among the workshop's ten that uses `ops` is the Postmortem assistant, which drafts a postmortem skeleton for a given incident.